**Getting the author's actual words**

Rafael edits a magazine and uses a Python tool that summarizes long reports with Claude on Google Cloud's Vertex AI. For every summarized point he hunts through the PDF by hand to find the sentence it came from, because he wants the original wording, not a paraphrase.

Claude's citations feature hands him that wording. Once the report's document block includes a `title` and `"citations": { "enabled": True }`, Claude's response comes back as structured content with citations, and each citation has a field called `cited_text`. That field is the exact text Claude is referencing from the provided document. His tool can print `cited_text` under each summarized point, together with `start_page_number` and `end_page_number` from the same PDF citation, so Rafael reads the original passage next to Claude's summary without searching for it.